Claude Tag gathers background in three ways: it reads the Slack thread it is tagged in, it can search the workspace's public channels, and it works with the channel's connections, meaning the tools an admin linked for that channel. Background that already sits in a thread, channel or connected tool therefore needs only a link, followed by the desired outcome in one sentence:

```text
@Claude take over the bug in the thread linked above. Fix it and open a draft PR.
```